Guests using a hotel concierge bot type "hi" and wait longer than expected for a reply. The bot runs Claude Fable 5.2 at default settings on the Claude API. The developer added "Answer directly, without deliberating" to the system prompt, and the delay stayed.

The default effort for Claude Fable 5.2 on the Claude API is `high`. At `high` and above, the model thinks before almost every reply, greetings included. The prompt workaround is not dependable: in Anthropic's testing, an instruction to answer directly without deliberating didn't stop Claude Fable 5.2 from thinking at `medium` and above.

When basic requests take too long or cost too much, the remedy is a lower effort for those turns. The `low` level suits quick back-and-forth like greetings and checkout-time questions, so the developer can send those turns at `low` and check the replies against the bot's evals.